Read-only GitHub access is a Claude Tag capability that Anthropic announced in its changelog on December 7, 2026, under the title "Claude Tag now supports read-only GitHub access". With it, an admin on a Team or Enterprise plan can let people in Slack ask Claude questions about a GitHub repository without letting Claude change that repository.